New guidance for a running agent should be added to the conversation, not written over the original system prompt. In the tool runner, the beta Claude SDK helper that executes tools automatically, edits to content already sent are best avoided. On models that support mid-conversation system messages and tool changes, take over the message history and put the new instructions after the current turn's tool results, as an appended system message.